**Fullscreen rendering: fixed input box and flat memory**

Fullscreen rendering, a research preview renderer for the Claude Code CLI, changes how the interface is drawn in the terminal. It pins the input box to the bottom of the screen, so the box doesn't shift while output streams in. It also keeps only the currently visible messages in the render tree, which holds memory use constant however long the conversation grows. Running `/tui fullscreen` in a conversation switches to this renderer.